For a weekend pub-quiz fundraiser, a volunteer wants a tiny Python script that writes trivia questions with `claude-opus-5-6`. Setting up SigV4, the AWS request signing that Claude Platform on AWS normally uses, isn't practical on the borrowed laptop.

Claude Platform on AWS, which Anthropic operates through AWS infrastructure, also accepts short-term API keys for cases like simple scripts and browsers. A key is minted with the token-generator package for the language in use and then passed as `api_key` on the client:

```python
from anthropic import AnthropicAWS

client = AnthropicAWS(api_key=short_term_key)  # region and workspace ID from env
```

The key won't last the whole weekend. Its lifetime is whichever is least among the requested duration, the expiry of the credential it was minted from, and 12 hours. A key made on Saturday morning has to be replaced for Sunday.